Handling every tool call yourself is one way to adopt the Claude Platform browser use tool, but it isn't the suggested starting point. The recommendation is to begin from a partner's integration or from what the SDKs already offer. Developers working in Python or TypeScript will find that their SDK includes a browser toolset class, which is in beta.